# Self-test: Claude Code plugin commands and messages

A marketplace is a catalog that Claude Code installs plugins from. Commands that start with `/` are typed in a Claude Code session, and commands that start with `claude` run in a shell.

**1. A forum post says to run `claude plugin add <source>`. What happens?**
The shell shows `error: unknown command 'add'`, because Claude Code has no such command. The replacement depends on the goal: `claude plugin marketplace add <source>` adds a marketplace, and `claude plugin install <plugin>@<marketplace>` installs a plugin.

**2. Does `/plugin add <source>` add a marketplace in a session?**
No. It opens the `/plugin` panel on the **Discover** tab. Type `/plugin marketplace add <source>` instead.

**3. Which session command replaces `/install <plugin>`?**
Use `/plugin install <plugin>@<marketplace>`. The shorter form doesn't exist and gets the reply `Unknown command: /install`.

**4. A colleague writes `claude plugins` with an "s". Is that a typo to fix?**
It works as written, since `claude plugins` is an alias of `claude plugin`.

**5. Are `claude plugin remove` and `claude plugin uninstall` different operations?**
They are the same operation. `remove` is an alias of `uninstall`.

**6. Claude Code prints `hooks module did not load`. What does that say about the plugin?**
The plugin is a mod, and the message `hooks module not loaded` says the same thing. In both cases, follow the troubleshooting for a mod that doesn't load.